A backend developer spends whole afternoons in one Claude Code conversation. Waiting for it to be condensed into a summary breaks her flow, and when she returns from a two-hour meeting, the agents that finished earlier are no longer ready.

Claude Code 2.1.341 improved both.

Compaction, the step that summarizes a conversation, became faster. `/compact`, auto-compact and `/rewind` now write the summary directly, without producing a draft first.

The agents view also keeps finished agents around longer. While that view is open, agents that have finished usually stay ready for up to 4 hours, where the earlier limit was one hour. The longer period depends on the view being open, so she leaves it open before her meeting. The changelog says "usually", so 4 hours is an upper limit and not a guarantee.